**`tool_use` blocks from the browser toolset all need answers**

A `tool_use` block from the Claude API's browser use tool (`browser_toolset_20260801`) is one requested browser operation, called a member call. Each such block obliges your application to send back a matching `tool_result`; if one is missing, the API rejects the next request. The obligation also covers members that your browser code never implemented and members that you disabled. Those calls are answered with an error result, meaning a `tool_result` with `is_error: true` and explanatory text.